Do you have to check the server certificate of a Claude Enterprise MCP tunnel's proxy and renew it yourself? That depends on whether you issued it. With a setup token the answer is no, since the tunnel stack's setup component issues and renews it, and the same is true when you bring only your certificate authority (CA). The answer is yes under exactly one of the three options: your own server certificate.